**Troubleshooting: "I hit a usage limit on my Claude Max plan"**

**Symptom:** You subscribe to Claude Max and have run out of usage sooner than you expected.

**Cause:** Max is not unlimited. It gives five times the Pro plan's usage every five hours and every week, and three limits apply:

1. A five-hour limit, also called the session limit.
2. A weekly limit that counts usage across all models.
3. A separate weekly limit for Fable.

Anthropic may also restrict usage in other ways at its discretion, for example through weekly and monthly caps or limits on particular models and features. These help manage capacity and keep access fair for all users. Uninterrupted service is not guaranteed.

**What to do:**

- **Find out when the weekly limit resets.** Open Settings > Usage to see your next reset time. Each account is assigned a fixed day and time for the weekly reset. It does not move according to when you start using Claude or when your subscription began, and every cycle gives you the full weekly allowance.
- **Use a limit reset if you have one.** A limit reset returns your five-hour session limit or your weekly usage limits to full. This option exists only for a subscriber who has a limit reset available.
- **Consider a larger plan if this keeps happening.** The Ultra plan is the option for people who need more usage than Max includes.